An internal tool at a logistics firm lets team leads type optional instructions for their assistant into a settings box. Many leave it blank. Henrik, who wrote the Python backend, forwards whatever the box holds to Claude on Amazon Bedrock, so a blank box becomes `system=[{"text": ""}]`.

That request breaks a requirement. The box's content is used as a system prompt, the guidance that sets Claude's role, and a system prompt passed through the Amazon Bedrock `converse` call cannot be an empty string. It must contain at least one character. Henrik should add the `system` parameter only when there is text to send:

```python
params = {"modelId": model_id, "messages": messages}

if system:
    params["system"] = [{"text": system}]

response = client.converse(**params)
```

When the box is blank, no system prompt is sent and Claude responds as its default self.